An account manager at an agency has an idea for automating a weekly chore, but the engineering queue is months long. He also wants to see what others have already built before proposing anything.

At Brainlabs, both needs were covered, according to Anthropic's case study on the media agency's Claude Cowork rollout. Every skill, meaning each reusable automation written for Claude, was made readable by all staff. "We've made all of them open," CTO Ben Vincent said. "Anyone in the company can go in and read the details of any skill." A "suggest a skill" process gave any employee a way to propose a new automation without going through engineering. An org-wide skills guideline set the bar for quality. An employee in his position could read the existing skills first, then submit the idea through that process.